An organization's decision to disable fast mode is still enforced by the API, whatever a Claude Code user does to the local availability check. On such a rejection, the request is retried at standard speed, fast mode is switched off, and `/fast` says the organization has disabled it. This holds with either skip variable set, because the reach of `CLAUDE_CODE_SKIP_FAST_MODE_NETWORK_ERRORS` and `CLAUDE_CODE_SKIP_FAST_MODE_ORG_CHECK` ends at the check that the client performs.